An `anthropic.` or `global.anthropic.` prefix appears only in the Amazon Bedrock IDs for Claude Opus 5. The string `global.anthropic.claude-opus-5` selects the model on Amazon Bedrock (bedrock-runtime), and `anthropic.claude-opus-5` selects it on Amazon Bedrock. Claude Platform on AWS takes no prefix: like Microsoft Foundry, the Claude API, and Claude Models on Google Cloud (whether Google managed or Anthropic managed), it names the model `claude-opus-5`.